**Q: My exam is six weeks away. I assume cram mode in the claude-for-legal study planner is locked until I'm inside the last month?**

That assumption is mistaken. The `/law-student:study-plan` skill in claude-for-legal normally uses cram mode when the exam is less than 4 weeks away, but the `--cram` flag is a user override that forces it even when you are more than 4 weeks out:

```
/law-student:study-plan --cram
```

Cram mode means 80/20 prioritization of high-yield topics, MBE blocks every day, and a taper in the last 2-3 days. The skill is explicit about the cost: favoring high-yield topics over full coverage leaves gaps. Its high-yield picks come from historical subject frequency and are not a prediction of what will be tested.